An audit of the allow and block lists used with Claude's web tools should look for any character outside ASCII, and new entries should stick to ASCII from the start. The reason is that a lookalike letter changes which domain an entry refers to. A list holding `amazon.com` does not refer to `аmazon.com`, whose first letter is Cyrillic, though the two are visually indistinguishable. Getting past a domain filter this way is called a homograph attack.